The maker of a crossword-construction tool sees the Claude API drop a block of Claude Fable 5.1's earlier reasoning. She checks her side thoroughly. The diff script `prefix_diff.py` shows no change between the two requests, the digests match, the model is the same, and the diagnosis carries no pattern word. She wonders whether to add retry logic or rewrite her storage layer.

Neither is called for. Preserved thinking verifies replayed `thinking` blocks against an unchanged conversation, and the usual failures trace back to an edit made by the harness, the app code that assembles requests. A drop or a 400 with no pattern, on a request pair where nothing sent differs, is not a harness bug.

The right step is to report the request id to Anthropic, once the empty diff and matching digests are confirmed.